**Checking what really changed in a hands-off run**

To find out what an unsupervised Claude Code run did to your code, look at the changes themselves before you read Claude's own account of them. The check has two stages. First, have the changes walked through and any issues flagged, which is what this command does in Claude Code:

```
/code-review
```

After that, inspect the changes personally by reading the output of:

```
git diff
```